`lucid-create-flowchart` is the skill in the Lucid plugin for Claude that creates or edits Lucid flowcharts and process maps. Its scope includes ownership swimlanes (lanes that group steps by owner), inserting steps, and reorganizing branches. The plugin's marketplace listing states the condition for using it: the view that has been requested shows process steps and decisions.